Developers updating a Zoom Windows Meeting SDK app that still relies on the older smart summary controller should move to `IMeetingAICompanionController`. It is the named replacement for `IMeetingSmartSummaryController`, which is deprecated, according to the singleton hierarchy guide of the Zoom plugin, a partner-built plugin in Anthropic's knowledge-work-plugins repository. AI Companion is one of the core meeting features in that guide, and its navigation path starts at `IMeetingService`.

```
IMeetingService → GetMeetingAICompanionController()
```